Monday's run of a wedding-toast writer's eval scored 78%. After a prompt edit, Tuesday's scored 81%, and the product manager wants to ship the new Claude prompt on the strength of those three points.

A bare average does not show whether the gap is a real gain or noise. An eval runner for a Claude app therefore ends by printing a summary line with two things: the headline score and a confidence interval around it. The interval is what allows a reader to tell signal from noise, and an eval is meant to be solid enough to support deploy decisions.

For the toast writer, the change is to the runner's last step. After it has graded every output and written per-case results to disk, it reports the interval next to the score, so Monday and Tuesday are compared with their uncertainty in view.